If a Claude workspace is still held to its old rate limit shortly after you raised it, allow about an hour, because the previous values stay in force until the change takes effect. A list call made right after the change may not reflect it yet either. To see what was changed, read the response of the update itself, the `POST` to the workspace rate limits endpoint of the Admin API's Rate Limits API, which includes the request's changes.